`transcripts_storage`, a member of `inference_data_privacy` in the Anthropic Terraform resource `anthropic_beta_workspace`, sets where copies of the Workspace's transcripts and its cases go. Cases are Anthropic's safety findings about those transcripts. `external` sends the copies, once the attach takes effect, to the External Storage that `external_storage_id` names. `internal` means no External Storage, so no copies are made. If the argument is left out, a new workspace gets `internal` and an existing workspace keeps its value.

```terraform
transcripts_storage = { external = { external_storage_id = "estrg_..." } }
```